The error "Failed to get token from azureADTokenProvider: ChainedTokenCredential authentication failed" can appear when the Claude Code CLI is configured to use Microsoft Foundry. It has two fixes. One is to configure Microsoft Entra ID on the environment, so that Claude Code can get tokens through the Azure SDK default credential chain, for example from an `az login` session. The other is to copy an API key from the **Endpoints and keys** section of the resource in the Microsoft Foundry portal and set it as `ANTHROPIC_FOUNDRY_API_KEY`:

```bash
export ANTHROPIC_FOUNDRY_API_KEY=your-azure-api-key
```